While recovering a colleague's assistant history after a Windows Office update, a systems administrator spots the old settings folder in the previous profile. Copying it across looks like a quick way to bring back the colleague's preferences too.

When restoring the earlier Claude for M365 store on Windows, he should leave the current Local Storage folder in place and not copy the earlier one over it. Local storage is one database for the whole browser profile, not a folder that belongs only to this add-in. The earlier folder therefore also holds the earlier sign-in, if there was one, and the data of every other address that uses the profile.

The restore moves only the IndexedDB folders, which hold chat history and uploaded skills. The colleague re-enters earlier settings, such as Instructions, by hand.